Fast mode has different terms on Claude Opus 5.5 and Claude Opus 5. On Claude Opus 5.5 it costs $8 / $40 and needs no beta flag; Microsoft Foundry serves it hosted on Azure only, as a separate deployment named `claude-opus-5-5-fast`. On Claude Opus 5 it is a research preview on the first-party Claude API, costs $10 / $50, and requires beta `fast-mode-2026-02-01` in Messages API requests.